A developer at a video streaming company prototyped an episode tagging service against the first-party Claude API. Production runs on AWS, and he dreads writing a translation layer that reshapes each request for a different cloud interface.

Claude in Amazon Bedrock (`bedrock-mantle`) removes the need for that layer. On April 7, 2026, the Messages API became available on Amazon Bedrock in research preview through an endpoint at `/anthropic/v1/messages`. It accepts the same request shape as the first-party Claude API, so the prototype's request structure carries over. The endpoint runs on AWS-managed infrastructure with zero operator access. At that launch it was offered in `us-east-1`, and access was requested through an Anthropic account executive. Those were launch conditions: on April 16, 2026, Claude in Amazon Bedrock opened to all Amazon Bedrock customers, with Claude Opus 4.7 and Claude Haiku 4.5 available self-serve in 27 AWS regions.